The webhook signing key, stored as `ANTHROPIC_WEBHOOK_SIGNING_KEY`, has the format `whsec_...` and serves one purpose in a Claude Managed Agents self-hosted setup: verifying webhook signatures. It is relevant when workers use webhook-driven wake, meaning an incoming webhook starts them. The Anthropic SDK reads this environment variable automatically for `client.beta.webhooks.unwrap()`, so setting it in the handler's environment is enough for that call to find the key. It is separate from `ANTHROPIC_ENVIRONMENT_KEY`, which covers the environment's work queue.